The patch review brief in the Claude Security plugin for Claude Code limits what counts as an objection to a patch. It states: "A pre-existing weakness unrelated to this finding is a matter for a scan, not an objection to this patch." Here the finding is the vulnerability that the patch addresses, and a scan is the plugin's hunt for vulnerabilities across a codebase. The rule applies when both conditions hold: the weakness existed before the change, and it has no relation to the finding.